Customers of a flat-pack furniture helper paste links to assembly instructions. Some links open product pages and others open PDF booklets, so the developer has been planning a separate document converter.

The web fetch tool on the Claude API covers both kinds. For a webpage, the API retrieves the full text content. For a PDF, it returns base64-encoded data and processes it the same way as a PDF attached directly to the request. With the Python SDK:

```python
import anthropic

client = anthropic.Anthropic()

response = client.messages.create(
    model="claude-opus-5-6",
    max_tokens=4096,
    messages=[
        {
            "role": "user",
            "content": "Read https://example.com/bookshelf.pdf and list the parts.",
        }
    ],
    tools=[{"type": "web_fetch_20260318", "name": "web_fetch"}],
)
print(response)
```

One kind of link remains out of reach: web fetch currently does not support websites that are rendered dynamically with JavaScript.